Launch day went well at a courier cooperative: Claude could reach the rider-scheduling tools, and the developer wrote a follow-up ticket titled "Remove install-only firewall openings." One item on it was `api.anthropic.com`.

That item does not belong on a one-time list. In a Claude Enterprise MCP tunnel, the `setup` component connects outbound to `api.anthropic.com` on 443 TCP on every run that uses a setup token. The first deployment is one such run. A later replacement of the CA (certificate authority) is another, and it needs the same path.

The developer has two workable options. One is to leave outbound 443 TCP to `api.anthropic.com` allowed from the cluster or host that runs the tunnel stack. The other is to make sure the rule is back in place before any further `setup` run, CA replacement included.